**Inspecting MCP tools and recovering dropped connections in Claude Code**

When an MCP connection over SSE dropped, Claude Code began reconnecting automatically as of version 1.0.18, released on June 9, 2025. Tool results that come back as a `resource_link` became supported later, in version 1.0.44 on July 7, 2025. To see which tools an MCP server offers, users got a detailed listing in 1.0.18, with titles and annotations added in 1.0.44. That listing is opened with the `/mcp` command.